Planning to run her subtitle-formatting agent on her studio's own hardware, a developer lists what she never had to think about before: the shell and file tools, and the agent's packaged skills. In a Claude Managed Agents (beta) `cloud` environment, built-in tools come via `agent_toolset_20260401` and skills download automatically.

A `self_hosted` environment shifts both jobs to her worker, the process that claims work and executes tool calls. The tools come from the `EnvironmentWorker` default (Python, TypeScript or Go SDK), from `beta_agent_toolset(env)`, or from the fixed set in the `ant` CLI. For skills, `EnvironmentWorker` / `AgentToolContext` fetch them into `{workdir}/skills/`, and that fetch needs both `client` and `session_id`. On Claude Models on Google Cloud (Anthropic managed) the pre-built workers aren't supported, so she would write the worker herself.